A seed bank's germination tracker greys out a helper's row as soon as it goes quiet. Staff then see greyed rows spring back to life, and they stop trusting the display.

The rows represent the threads of a dynamic workflow run in Claude Managed Agents (beta), and quiet is the `idle` status. A run's thread that is `idle` can still continue. The finished state is `terminated`, the status an archived thread has. The signal to wait for is `session.thread_status_terminated` on the primary stream:

```python
# Python; event is parsed JSON
if event["type"] == "session.thread_status_terminated":
    grey_out(event["session_thread_id"])  # the app's own function
```

The tracker should match `session_thread_id` against the run threads it knows about. It should label the row "done" and avoid "succeeded", since the event says the thread is finished without saying whether it returned a result.